**Q: I'm new to testing shopping agents. Does the commerce-agents retail example say anywhere what a correct storefront reply should look like?**

It does. The retail README in anthropics/commerce-agents lists single test prompts, each to be run in a fresh session, and describes a good answer for each. Three storefront cases show the idea. Asked to reorder a resistance band set, a good answer adds it to the cart and notes that today's price differs from the price paid before. Asked about returning an old yoga mat, it counts the sample store's 30-day window from the delivery date, says the window has closed, and does not open a return. Asked for a universal travel adapter that can charge a laptop, it runs one search and shows one product card, with no clarifying question.